Amazon Bedrock (bedrock-runtime) and Amazon Bedrock share stable availability for Claude vision, the ability to send images to Claude, and they share the same three restrictions:

- **Source type:** images must be base64-encoded in the request, so URL and Files API `file_id` sources are out.
- **Image size:** each image can be up to 5 MB, counted after base64 encoding.
- **Request size:** the total request size is lower.